**Test plan: bad tool input and interrupted streams in a Java Claude agent**

This plan covers an agent that streams tool use from the Claude Messages API with the Anthropic Java SDK. The agent has two modes. In manual mode it feeds stream events to a `MessageAccumulator`, the helper that builds the final `Message`, and runs tools itself. In runner mode it calls `toolRunner.streaming()`, which supplies a separate `StreamResponse` for each turn and executes the tools for the agent.

**Case 1: manual mode, tool input cut off.** The SDK returns the input as `{}`. Expected: the agent reads `stopReason()`, inspects the input and declines to run the tool.

**Case 2: manual mode, input that is not valid JSON.** The input again appears as `{}`, the same value as in case 1. Expected: the agent's input check, made before the call, stops the tool from running with an empty object.

**Case 3: runner mode, call cut off by `max_tokens`.** The runner skips such a call. Expected: the tool's code is never entered.

**Case 4: runner mode, invalid JSON.** The runner does not skip this call and executes the tool. Expected: the tool's own validation rejects the input. A check placed anywhere that the runner bypasses fails this case, which is why runner mode keeps validation in the tool body.

**Case 5: manual mode, reading abandoned midway.** The test stops consuming events early and then calls `accumulator.message()`. Expected: the call throws, since it succeeds only after the stream has been read to its end, and the agent runs no tool from the partial response.